"Agent" has a precise meaning in Claude Managed Agents (beta). It is the configuration that bundles a model, a system prompt, tools, MCP servers and skills. A developer creates it a single time. After that, each session, which is a running instance that performs a specific task, identifies the agent by its ID, so one definition serves many sessions.